**Q: Which TCGA cohorts can I query with the Owkin connector in Claude? I need to know whether mine is covered before signing up.**

The features of Owkin's Pathology Explorer are available on 26 TCGA cohorts:

TCGA_ACC, TCGA_BLCA, TCGA_BRCA, TCGA_CESC, TCGA_CHOL, TCGA_COAD, TCGA_DLBC, TCGA_ESCA, TCGA_HNSC, TCGA_KICH, TCGA_KIRC, TCGA_KIRP, TCGA_LIHC, TCGA_LUAD, TCGA_LUSC, TCGA_MESO, TCGA_OV, TCGA_PAAD, TCGA_PRAD, TCGA_READ, TCGA_SARC, TCGA_STAD, TCGA_THCA, TCGA_THYM, TCGA_UCEC and TCGA_UCS.

Check your cohort's code against that list. For these cohorts, Claude can use the connector to reach the slide-level features that Pathology Explorer derives from H&E slides, including cell counts and densities, nucleus morphology and spatial organization.